Mariam builds an assistant for a small law office. It should notice mail from two senders, a court clerk and an opposing firm, and her first draft tries to pack both watches into one periodic check.

The MCP Events extension, as accepted in SEP-3415 (Final, created 2026-10-05), covers this with poll delivery, but it is built differently from her draft. A subscription is an event type `name` together with its `arguments`, and every `events/poll` request carries exactly one of them. Watching two senders with two different sets of arguments means two subscriptions, so her client runs two poll loops, each sending its own `events/poll` requests and passing back the cursor it last received. The client SDK makes these calls as a protocol-level operation, not as LLM tool calls. Poll is available only for event types that advertise it in `events/list`.